Some Claude structured outputs requests get retried by the Claude API itself after a JSON output schema compilation error. The errors in question come before Claude runs: a 529 `overloaded_error` while the API is busy compiling schemas, and a 429 `rate_limit_error` when the organization's compile time is spent. The requests treated this way are those in a batch, and the retries last only until that batch expires.